`autoModeRules`, the key that supplies an organization's Auto mode rules to Claude Desktop on 3P (third-party mode, since version 6.28899.2), is labeled consent required. When a bootstrap server, a server that returns configuration values to the app, delivers it, the value applies only after the user approves it. The exception is a bootstrap server whose address was set by machine-scoped device management. The `trustBootstrapDelivery` key overrides that default. Setting `autoModeRules` in an MDM profile, the local configuration file or the Enterprise Admin Console requires no approval.